**What never reaches a cloud platform's host**

`ANTHROPIC_API_KEY`, `ANTHROPIC_AUTH_TOKEN` and profiles are first-party credentials, and none of them may be sent to a cloud platform's host. Where a platform lacks a resource, there are two accepted outcomes: the resource is absent from the client's type, or using it fails with an error stating that the platform doesn't serve it. Anthropic sets these constraints on the platform clients of its Claude SDKs through their shared rules.